**Token endpoint field in claude.ai keeps rejecting my URL. It's valid HTTPS. Why?**

Being a valid URL isn't enough. In the Tunnel OAuth configuration for an MCP tunnel in Claude Enterprise, the **Token endpoint** field takes only two kinds of address:

- A URL under `tunnel.anthropic.com`.
- A URL on the same origin as the value in **Authorization endpoint**.

Anything else is refused. For example, if **Authorization endpoint** is on `https://login.example.com`, a token URL on that origin is accepted, while one on `https://tokens.example.com` is not.

If Claude can't reach your token endpoint, route the authorization server through the tunnel and enter that route's tunnel hostname in **Token endpoint**.